**Reviewing a teammate's system prompt for our app, which has `code_execution` plus a local bash tool. All it says is "these are separate." Enough?**

That line covers only part of it. For a Claude API app that combines the code execution tool with client-side execution tools, the prompt should make four points: nothing persists across environments, what the sandbox is for, what the client tools are for, and how results move between them. This wording covers all four:

```text
When multiple code execution environments are available, be aware that:
- Variables, files, and state do NOT persist between different execution environments
- Use the code_execution tool for general-purpose computation in Anthropic's sandboxed environment
- Use client-provided execution tools (e.g., bash) when you need access to the user's local system, files, or data
- If you need to pass results between environments, explicitly include outputs in subsequent tool calls rather than assuming shared state
```